A governance coordinator at a startup keeps a hand-edited list of how colleagues use Claude and rebuilds a report from it for each leadership meeting. Her company has Claude Enterprise and already uses Vanta AI Governance.

Vanta's integration could produce that list for her. It uses the Claude Compliance API to build an AI inventory from Claude Enterprise chats and from Claude Code and Cowork sessions inside its AI Governance product. Teams can then monitor Claude usage and produce audit-ready reports against their policies and controls.

She should confirm access first. The integration is available in beta to select Vanta AI Governance customers using Claude Enterprise, with general availability planned for January 2027. If her company is included, the Primary Owner enables the Compliance API in Organization settings > API, an access key is created under Keys, and the Vanta setup guide covers the rest.